`BrowserHoldKeyInput` is the input object for the `hold_key` action in the Claude Messages API browser toolset. It has three fields. `duration` is a number giving the seconds to hold the key down, with a minimum of 0 and a maximum of 30. `text` is a string naming the key or chord to hold. `tab_id` is optional and identifies the tab to act on. The following input leaves `tab_id` out and holds "BackSpace" for five seconds:

```json
{
  "duration": 5,
  "text": "BackSpace"
}
```